After the exit ticket of a tiered social studies lesson, each result leads somewhere definite. Students who passed move toward a forward standard or an upcoming lesson. Those marked "Almost there" receive a small-group or conferring move aimed at one specific gap. Those marked "Needs re-teaching" receive a named reteach strategy, or a Tier 2/3 flag when the gap persists. This routing is the Next Steps section, which follows two "Why this works" sections, each explaining a single tier design choice, at the end of the teacher plan in Anthropic's `k12-lesson-differentiation` skill.